**Q: Walk me through purging credentials from the cluster for a compromised MCP tunnel in Claude Enterprise. It's a Helm install, the tunnel is archived, and the release is uninstalled.**

Work in that install's own cluster context. If it has another install name, use it in place of `mcp-tunnel`.

List the Secrets, and find `mcp-tunnel` plus each one that you created for a token, a certificate authority, or a certificate:

```bash
kubectl -n mcp-tunnel get secrets
```

Edit the delete line so that it names every Secret you found, then run both lines:

```bash
kubectl -n mcp-tunnel delete secret mcp-tunnel tunnel-connect
kubectl -n mcp-tunnel get pods,secrets
```

The final list should show nothing from this install, except renewal pods that stay on Argo CD. If security needs evidence, copy the credentials to encrypted offline storage before deleting.